**item in the Claude marketplace: an overview**

item is a listing in the Claude marketplace on claude.com. Its tagline is "Search, analyze, and act on CRM data." CRM stands for customer relationship management, and CRM data means the records a business keeps about its customers. With item, users can browse, summarize, update, and analyze that customer data directly from Claude. The four verbs cover both reading records and changing them.

The listing names seven kinds of live context that item connects:

1. contacts
2. companies
3. deals
4. lists
5. saved views
6. notes
7. relationship history

According to the listing, this connection serves three ends. The assistant can answer account questions, it can find the right records, and it can help move work forward. The listing adds that all of this happens "without jumping between tabs."

The description closes with a statement of purpose: "Turn scattered CRM data into usable context for research, planning, follow-ups, and customer-facing work." That sentence names one problem, data that is scattered, and four kinds of work that the gathered context is meant to support. These benefits are the listing's own claims about item.

Alongside the description, the item page in the Claude marketplace carries an "Add to Claude" link and a list of the tools that item provides.